Some integration problems show up only outside a test environment, and teams want cost and latency figures plus confidence in an agent before it goes live. Anthropic's forward deployed engineers obtain these by letting the agent work live cases next to the existing process while nobody acts on what it produces. Experts score both with one rubric, and each agent mistake joins the golden dataset of eval cases for more rounds of improvement. Their playbook calls this stage, step 10, production shadow mode.